A cinema chain's Java admin panel has a "show inherited values" switch above a paged table of Claude's Slack configuration. When a user flips the switch on page three and clicks Next, the panel gets a `400`.

The panel is sending its old cursor with a new query. In the Claude Tag API (beta, Claude Enterprise organizations only), a list is paged by passing the previous response's `next_page` cursor as `page`, and all the other query parameters must stay the same from one request to the next. The switch controls `include_inherited`, which selects stored or inherited values, and changing it while paging returns `400`. The parameter is `includeInherited` in Java and PHP and `IncludeInherited` in C# and Go.

When the switch changes, the panel should drop the saved cursor and request the list from the start, without `page`.